Impressions and reach are separate social media metrics in the performance-report skill of Anthropic's knowledge-work-plugins marketing plugin. Impressions count the times content was displayed, while reach counts the unique users who saw it. Engagement rate is (likes + comments + shares) / reach and shows content resonance. Share/repost rate is shares / reach and shows virality and advocacy. Social click-through rate is link clicks / impressions.